**Q: I keep seeing "Tier 1" next to some MCP SDKs. What's the system behind that, and who runs it?**

Model Context Protocol (MCP) SDKs are sorted into three tiers: Tier 1 (Fully Supported), Tier 2 (Commitment to Full Support) and Tier 3 (Experimental). The scheme was adopted through SEP-1730, a Specification Enhancement Proposal (SEP), and changing it takes a Process SEP. The MCP SDK Working Group operates the tiers. To find out where a particular SDK stands right now, look at the MCP SDKs page, which shows the current tier of each one.